**Q: I'm adding a `/plain` command to my Claude Code mod that takes the Desktop app backdrop off. Is there an easy confirmation message to show?**

Yes. `$.theme.clear()` resolves with a `reason`, and your `command.run` hook can return it as the command's text:

```javascript
on('command.run', { command: 'plain' }, async ($) => {
  const cleared = await $.theme.clear()
  return { text: cleared.reason }
})
```

When the user runs `/plain` at the Claude Code prompt, the transcript shows the text after the mod's name. For a mod named `night-sky`, the line reads `night-sky: the theme is cleared`.

`$.theme.clear` requires Claude Code v2.1.319 or later. It removes the session's backdrop, colors, message style, and sound whichever mod set them, so keep the call behind a user request like this command.